**Four misconceptions about linked cloud accounts in the Verification Portal**

A linked cloud account is an AWS account, Google Cloud project, or Azure subscription that has been linked in the Verification Portal. These four beliefs about linking and about the portal's **Refresh** action are mistaken.

**“Once I've granted access, setup is finished.”** Granting verification access is the middle stage of three. Identifying the cloud account comes before it and verifying comes after it. An account with the status **Waiting for verification** or **Verification failed** isn't linked yet.

**“If Refresh doesn't link my Claude Platform organization, I should keep clicking.”** A second click is the remedy for only one of the two messages, and only under a condition. For “No Claude Platform organization was found for this account”, click **Refresh** again in a few minutes if you created the organization recently.

**“Both Refresh messages mean the same thing, so one fix covers them.”** The other message, “The Claude Platform organization on this account is already managed under another Verification Portal profile”, has its own remedies: sign in as an admin of that organization, or contact Anthropic support. Waiting isn't among them.

**“Only the account team can help with a linking problem.”** The Anthropic account team is one route to more help, and Anthropic support is the other. Support is reached through https://support.claude.com/en/articles/9015913-how-to-get-support. Some messages do point to a specific contact. For example, “This subscription couldn’t be linked” on an Azure subscription calls for contacting the account team and giving them the subscription ID.